"Usage limit reached" appears on a custom Claude for iOS widget that asks Claude for answers when you are past your plan's usage limit and have no usage credits available. A custom widget is one that Claude makes in a chat for your iPhone or iPad Home Screen, a beta feature of the Pro, Max, and Ultra plans. With usage credits turned on, answers past the plan limit use those credits instead.